**A valid token that lacks the needed permission**

A backend service may present an MCP (Model Context Protocol) server with an access token that passes validation and has the right audience, yet does not cover the operation it asks for. Servers accepting OAuth client credentials tokens must therefore look further and confirm that the token carries the required scopes for that specific operation. Under the OAuth Client Credentials extension, identified as `io.modelcontextprotocol/oauth-client-credentials`, this step is checking scopes, and it follows token and audience validation.